While planning a work schedule with Claude, a museum guide mentions a knee condition and a religious holiday she observes. Afterward she reads through the list of things Claude has remembered about her and finds her job details there, but neither of those two remarks.

This is the default behavior of Claude's memory, the set of topics Claude keeps about a user between conversations. Anthropic's announcement of August 25, 2026 says that, by default, Claude does not store topics related to personal or sensitive subject matter. The areas it lists are health, race, ethnicity, religious beliefs, politics, gender identity, and other similar areas. Her knee condition falls under health and the holiday under religious beliefs, so neither was saved. If she tires of re-explaining such topics, she can turn on "include sensitive topics in memory" in Memory settings.